Three M&A work products in the corporate-legal plugin of Anthropic's claude-for-legal repository draw on the same diligence review. The deal team brief, built by `deal-team-summary`, receives findings in aggregate; the disclosure schedule, handled by `material-contract-schedule`, receives extractions at the level of individual contracts; and `closing-checklist` turns findings that call for a discrete pre-closing step into items. The skill that feeds all three is `diligence-issue-extraction`.